You compare the most recent assistant turn with the Claude API response it came from, find them identical, and still get a 400 error about modified thinking. Look further back. A change to a `thinking` or `redacted_thinking` block in the second turn of a ten-turn conversation can trigger it too, since any assistant turn may hold the altered block. The message says that blocks in the "latest assistant message" cannot be modified even then.